**Why srt does not regrant a Windows directory every session**

Giving write access to a directory on Windows means writing an access entry that the system propagates to each file below it. The time grows with the tree, and removing the entry costs the same amount a second time. To avoid paying that repeatedly, Anthropic Sandbox Runtime (srt), in its Windows (alpha) implementation, grants an `allowWrite` root on first use only. Later sessions have `initialize()` read one access list for each root, while `reset()` leaves the permission standing. These permissions that outlast a session are srt's kept write grants.